# Memo to a new teammate: our pair-programming agent on Claude Managed Agents

You asked why the agent that helps us explore the codebase is configured so plainly. Here is the reasoning.

It has no outcome. An outcome is a rubric the harness grades a deliverable against, and our sessions have no single deliverable: a developer asks, steers, and asks again. Interactive jobs of this sort, and jobs that answer a stream of requests, use a conversational kickoff. Nobody defines an outcome for each reply.

The code arrives through a `github_repository` resource, which puts the repository on disk for the session. We give it the repository URL and supply the token at session setup. Both `mount_path` and `checkout` are optional. The mount is only a filesystem, so if we ever want the agent to open pull requests we will need the GitHub MCP server as well.

You will sometimes see a call stop and wait. The prebuilt toolset has this in its `default_config`:

```yaml
permission_policy: {type: auto}
```

With that policy the server sorts the calls: safe ones go ahead, high-risk ones are denied, and any it cannot judge is paused.

Dynamic workflows, the feature for spreading a many-part job over several agents, are off. The questions we ask are simple, we want the agent's cost kept down, and every agent in a workflow run consumes tokens.

The model is `claude-opus-5-6`, the default for an agent config. Claude Fable 5.2 (`claude-fable-5-2`) is kept for the hardest long-horizon work, and answering questions about a module is not that.